**Daloopa and S&P Global together in the investment memo workflow**

Daloopa and S&P Global play complementary roles in Claude's single-company investment memo workflow. Daloopa supplies the raw financial data on the target company. S&P Global adds competitive positioning through peer comparisons and business relationship mapping. Combining the two integrations gives the analysis both quantitative metrics and competitive context. Each provider may require a separate subscription or API key, and both integrations need to be enabled in Claude beforehand.